For rules of community behavior, the Anthropic DevRel team's collection of Claude Code setups, skills and demos draws on two outside models. Version 2.1 of the Contributor Covenant supplied the text that was adapted, while Mozilla's code of conduct enforcement ladder inspired the Community Impact Guidelines that set consequences. The result, titled Contributor Covenant Code of Conduct, is the file `CODE_OF_CONDUCT.md` in anthropics/claude-code-playground on GitHub.